**My scripted, non-interactive Claude Code job hits the web search limit and never recovers. In the terminal the allowance comes back over time, so I assumed it would here too.**

The two kinds of session have different defaults. In an interactive terminal session, the WebSearch limit refills at `100` calls per hour. In a non-interactive session the default rate is `0`, which turns refill off.

On Claude Code v2.1.290 or later, `CLAUDE_CODE_WEB_SEARCH_REFILLS_PER_HOUR` sets that rate in calls per hour. To give your job the interactive rate, set it before the job launches Claude Code:

```bash
export CLAUDE_CODE_WEB_SEARCH_REFILLS_PER_HOUR=100
```

Use plain digits only. Any other spelling reads as unset, which in a non-interactive session puts you back at no refill.